**I just installed the Better Stack plugin in Claude. I assume connect-betterstack only hooks up the server and I have to test the connection some other way?**

The skill does both parts. According to the Better Stack plugin's listing in the Claude marketplace, connect-betterstack connects the Better Stack MCP server and also checks that it works. Your situation matches its stated purpose: the skill is meant for use when a user installs the Better Stack plugin, and also when a user asks to set the plugin up. It is one of the skills included with the plugin, alongside others such as chart-alerts and dashboard-builder.